**Where do I look up which Claude models lock effort for a whole conversation when thinking is off?**

The list is "Thinking types by model", part of Thinking configuration. It names the several models that turn off thinking only at `high` effort or lower, and on those same models effort can't change partway through a conversation. Claude Opus 5 and Claude Haiku 5.5 (with `thinking.type` set to `"disabled"`) and Claude Sonnet 5.5 (with `"between_tools"`) carry that `high`-or-lower limit on the Messages API. If you run one of them with thinking off, choose the effort level before the first message. The choice still matters, since effort applies to the text and tool calls even when no reasoning blocks are produced.